A manufacturing company budgeted its LLM gateway for the firmware and data teams only. Olga registered Claude Code in Microsoft Entra ID so those developers could sign in with work accounts, and during testing a colleague from another department signed in without any trouble.

That is Entra ID's starting behavior: everyone in the tenant can sign in until the application is restricted. In Claude Code's company-account sign-in (v2.1.347 or later), the choice of who may sign in is made at the identity provider, by assigning the registered application to the users or groups who are allowed to use the gateway.

Olga restricts the application in Microsoft Entra ID and assigns it to the firmware and data groups. An administrator on Okta or another OpenID Connect provider performs the same assignment step, giving the Claude Code application to the intended users or groups.